CMEK, Anthropic's customer-managed encryption keys feature, divides its parts between two places. Your cloud holds your key, inside your key management service (KMS), along with the audit log. Anthropic holds your stored data and the data keys that encrypt it. The data keys are what cross between the two sides, so that your key can wrap or unwrap them. Your key stays in the KMS at all times, your data is not sent there, and Anthropic retains no copy of your key.